Both the owning organization and the owning workspace are named twice in an Access Transparency event (`anthropic_access`, on the Compliance API Activity Feed). For the organization, the `org_...` tagged form is `organization_id` and the UUID form is `organization_uuid`. For the workspace, `workspace_id` may hold a string or null. The fourth field carries two caveats: it shows up only for access scoped to a workspace, and an inclusion proof doesn't cover it, because it is outside the leaf fields of the append-only, signed transparency log (beta). That UUID field is `workspace_uuid`.